**I keep hearing that Claude Code can talk to a running Grafana, not just to exported files. Is that true, and what does it actually add?**

That's true when you use the Grafana (self-hosted) plugin from the Claude marketplace. The plugin connects Claude Code to a live Grafana instance, and the connection goes through the official Grafana MCP server. It adds 40+ tools, which are intended for AI-assisted observability workflows. Those tools reach areas such as dashboards, Prometheus metrics, Loki logs, alerting and incidents in the Grafana instance that the plugin is connected to.